**Two cases where the local transcript default doesn't hold**

The Compliance API normally stores transcripts of sessions on users' machines for 6 years by default, but two situations differ. In one, only local sessions from Claude Code and Cowork are captured, and each transcript is kept for 30 days; this applies to organizations that have HIPAA readiness enabled. In the other, the local session is not captured at all, because zero data retention (ZDR) is in effect for it.